Marco leads a project whose repository is shared by employees and outside contractors. The checked-in Claude Code settings list extra folders and hosts for sandboxed commands. On his company machine, `/status` warns that those entries are ignored, and he wonders whether to delete them.

Claude Code shows this warning in `/status` and `claude doctor` when managed settings set `allowManagedReadPathsOnly` or `allowManagedDomainsOnly`. Those locks mean the `allowRead` or `allowedDomains` entries in the named file don't apply. The way to clear the warning is to remove the entries from the file it names.

In Marco's case the named file is the project's `.claude/settings.json`, which he shares. For a shared file, he can leave the entries in place for teammates without the lock, such as the contractors, and let the warning keep showing on his machine. The warning doesn't require any action.